**Why write fallback code at all?**

*Team lead, doubtful:* A junior engineer added a retry loop for refused Claude API requests. I thought fallback to another model always happened on the server, so I was going to reject the change. Am I wrong?

*Answer:* Partly. Server-side fallback is not available for every model, and Claude Haiku 5.5 is one model that lacks it. If your service calls `claude-haiku-5-5`, a loop in your own code is how a request with `stop_reason: "refusal"` reaches another model. The other good reason to write the retry yourself is custom logic that your app needs. So ask your engineer two things: does the model lack server-side fallback, and does the app need its own logic? A yes to either one justifies the loop.